The Anthropic Rust SDK, kept on GitHub as `anthropics/anthropic-sdk-rust`, has an `examples/` directory of runnable programs like its sibling repositories. One group of programs is missing from it: the refusal-fallback (`fallbacks`) examples, which demonstrate client-side middleware registration, fallback state and the server-side `fallbacks` parameter. Those examples are present in the Python, TypeScript, Java, Go, Ruby, C# and PHP SDK repositories. A Rust developer can still use `examples/` for the programs it does contain.